**Q: Hi! First time trying Claude Fable 5.2 for screen automation, and the snippet I copied uses `computer_20251124`. Will it run?**

Only on Amazon Bedrock. Claude Fable 5.2 rejects `computer_20251124` on every other platform, and Claude Mythos 5.2 does the same. A snippet with `computer_20250124` fares worse, since both models reject that version everywhere, Amazon Bedrock included.

Replace the entry with the computer toolset, the current way to let Claude operate a desktop through screenshots, mouse and keyboard:

```json
{"type": "computer_toolset_20260801"}
```

Both models take the toolset wherever computer use is offered. For Claude Fable 5.2, that includes Claude Platform on AWS, where the Amazon Bedrock exception for `computer_20251124` does not apply.